# How Claude Code enforces worktree isolation

A git worktree is a separate working directory with its own files and branch that shares history with the main checkout. Claude Code treats a session as *isolated* in two cases: you started it with `--worktree` and without `--tmux`, or Claude moved it into a worktree with the `EnterWorktree` tool.

```bash
claude --worktree feature-auth
```

For as long as the session stays isolated, three checks decide which tool calls Claude Code blocks.

**File edits.** An `Edit`, `Write` or `NotebookEdit` call aimed at a path in the main checkout is refused. When a file there needs to change, edit it yourself or start an interactive session in the main checkout.

**Command working directory.** Bash, PowerShell and Monitor commands are refused when their working directory resolves to the main checkout. They are also refused when Claude Code can't verify that the working directory stays outside it.

**Git redirects.** A Bash or Monitor command is refused when Claude Code can tell from its text that it points git at the main checkout. The redirect can take the form of `git -C`, `--git-dir`, a `GIT_DIR` or `GIT_WORK_TREE` variable, or a `cd` into the main checkout ahead of a git command. PowerShell commands don't get this check, because Claude Code applies only the working-directory check to them.

Each refusal reaches Claude as a tool error. The error names the worktree and says how to proceed.

These checks leave some routes open, such as a `cp` that writes into the main checkout. Your permissions and sandboxing settings still govern such commands.